**Unknown event names in a C# stream**

An app that reads a stream of server-sent events through the Anthropic C# SDK can receive an event whose name the SDK itself does not recognize. The client yields such events to the caller, so code that loops over a stream should be ready for them. This behavior came from a client change in release 12.59.0, published on 2026-10-20.